Developers who want to build an agent that investigates incidents, and get it working and shipped on Anthropic's Managed Agents platform, are the audience of one Code with Claude session. Its project is a single incident-investigator agent that participants build and ship themselves. The session's title is "Ship your first Managed Agent".